**Worked example: one GitHub agent, credentials chosen per session (PHP)**

Two developers, Alice and Bo, each want a Claude Managed Agents assistant to reach GitHub through an MCP (Model Context Protocol) server with their own credentials. A single agent serves both, because Managed Agents splits the job in two. The agent states which server exists and holds no authentication. A vault stores credentials for MCP server URLs, and each session attaches the vault or vaults that it needs.

The agent is created once, during setup. The code needs PHP SDK 1.0.0 or later; earlier versions require a `type:` argument on most `::with()` calls.

```php
use Anthropic\Beta\Agents\BetaManagedAgentsMCPToolsetParams;
use Anthropic\Beta\Agents\BetaManagedAgentsURLMCPServerParams;
use Anthropic\Beta\Sessions\BetaManagedAgentsAgentParams;

$agent = $client->beta->agents->create(
    name: 'GitHub Assistant',
    model: 'claude-opus-5-6',
    mcpServers: [
        BetaManagedAgentsURLMCPServerParams::with(
            name: 'github',
            url: 'https://api.githubcopilot.com/mcp/',
        ),
    ],
    tools: [
        BetaManagedAgentsMCPToolsetParams::with(mcpServerName: 'github'),
    ],
);
```

The word `github` appears twice on purpose: the toolset's `mcpServerName` has to equal the server's `name`.

Assume that `$aliceVault` holds Alice's credential for that URL and `$boVault` holds Bo's. Alice's session looks like this:

```php
$session = $client->beta->sessions->create(
    agent: BetaManagedAgentsAgentParams::with(id: $agent->id, version: $agent->version),
    environmentID: $environment->id,
    asyncTools: ['type' => 'enabled'],
    vaultIDs: [$aliceVault->id],
);
```

Bo's session differs in one line, `vaultIDs: [$boVault->id]`. The imports come from two namespaces: the server and toolset classes live in `Anthropic\Beta\Agents`, while `BetaManagedAgentsAgentParams` lives in `Anthropic\Beta\Sessions`.